Questions about what causes death in a given country, how much burden a disease carries, or which risk factors matter in a region can be put to Claude through a marketplace connector. The data behind it is the Institute for Health Metrics and Evaluation's Global Burden of Disease study, abbreviated GBD, and coverage extends to any country, region, cause or risk factor worldwide. The connector is called IHME GBD, and its Claude marketplace page is claude.com/marketplace/plugins/ihme-gbd.